**Defending a callback route against forwarded links**

A link forwarded to your user can log them in as someone else if your Sign in with Claude (beta) back end finds the pending sign-in by whatever value the URL supplies. The defense is to begin with this browser's own session, take the value stored there at the start of the flow, and compare it with the URL's. On a missing or mismatched value, or a bad `iss` (issuer), halt and redirect to an error page so that no code lingers in the address bar. The compared parameter is `state`.